**Price steps across generations of Claude Opus and Claude Sonnet in batches**

Within a model family, batch prices cluster into a few steps instead of changing with every version. The Message Batches API processes Messages requests asynchronously at half the standard Claude API price, and it states rates in dollars per MTok, one million tokens. Since output costs five times input for every model in the batch price list, knowing a step's input rate is enough to recover the other figure.

Opus has three steps. The newest holds Claude Opus 5.6 and Opus 5.5, at $2 / MTok input and $10 / MTok output. The middle step is the widest, with Claude Opus 5, 4.8, 4.7, 4.6 and 4.5 all at $2.50 and $12.50. The boundary therefore falls between Opus 5 and Opus 5.5, where the rate drops by 20 percent. The oldest step, $7.50 and $37.50, is three times the middle one and higher than any other batch rate. Its two members are retired: Claude Opus 4.1 except on Claude Models on Google Cloud (Google managed) and Bedrock, and Claude Opus 4 except on Claude Models on Google Cloud (Google managed). Retired models may still be offered on other cloud platforms.

Sonnet has two steps. Claude Sonnet 5.6, 5.5 and 5 cost $1 input and $5 output, one third less than the $1.50 and $7.50 of Claude Sonnet 4.6. Two retired models share that higher step. Claude Sonnet 4.5 is retired everywhere but Amazon Bedrock (bedrock-runtime), and Claude Sonnet 4 everywhere but Claude Models on Google Cloud (Google managed). A shared price therefore does not imply shared availability.